# Code review: frontmatter of a Claude Code rule

A pull request adds `.claude/rules/docs.md`, a Claude Code rule meant for the top-level markdown files and the TypeScript sources. The `paths` field lists glob patterns that scope the rule to matching files.

```markdown
---
description: Always update the changelog
paths:
  - "*.md"
  - "src/components/*.tsx"
  - "{a,b}/{c,d}/*.{ts,tsx}
---
```

**`description`.** Claude Code reads no rule field other than `paths`, which is itself optional and takes a YAML list or a comma-separated string. This line raises no error and does nothing. The frontmatter is also stripped before the rule enters context, so move the changelog instruction into the body.

**`*.md`.** This matches `.md` files anywhere under the base directory, just as `**/*.ts` does for `.ts` files. For files directly in the base directory only, write `/*.md`.

**`src/components/*.tsx`.** Subfolders of `src/components/` aren't covered. If the rule should apply to everything under `src/`, use `src/**/*`.

**Last entry, missing quote.** The closing `"` is absent. When the YAML doesn't parse, Claude Code ignores the whole frontmatter and loads the rule as though it had no `paths`. `claude --debug` shows the parse error.

**Last entry, braces.** Three groups of two expand to eight patterns, which is fine. Keep in mind that all brace patterns in a rule's list draw on one budget of 1,000 expanded patterns and 4 MiB, while brace-free ones cost nothing. A pattern that would go over is used as written, and its literal braces match no files.

Revised frontmatter:

```markdown
---
paths:
  - "/*.md"
  - "src/**/*"
  - "{a,b}/{c,d}/*.{ts,tsx}"
---
```